**Tidying up: I want to delete old Claude Code cloud scheduled tasks and some Cowork ones. Any side effects for the Compliance API?**

Yes. Deleting a Cowork scheduled task or a Claude Code cloud scheduled task also deletes the sessions that its runs started. Deleted remote sessions cannot be recovered through the Compliance API, so export any retrievable ones you want before removing the task. The cleanup leaves no entry in the Activity Feed either, because the feed does not record a user creating, editing, or deleting one of these tasks. You also can't take an inventory through the API beforehand: no Compliance API endpoint lists an organization's Cowork scheduled tasks or Claude Code cloud scheduled tasks.